**Q: I'm poking around Anthropic's knowledge-work-plugins repo. Is there anything in there about keeping a live socket open to Zoom?**

Yes. The Zoom plugin, under `partner-built/zoom-plugin` in the `anthropics/knowledge-work-plugins` GitHub repository, has a websockets skill, and one of its reference files is `skills/websockets/references/connection.md`. The file is titled "WebSockets - Connection Management" and describes itself as a detailed guide for managing WebSocket connections to Zoom. Its examples are written in JavaScript. It covers the connection lifecycle, authentication and token refresh, the connection URL, connection limits, keep-alive heartbeats and a reconnection strategy. The plugin as a whole is a Claude plugin for planning, building and debugging Zoom integrations.